Searching the repository settings for a secret to store, the developer of a comic-book cataloging tool finds nothing that proves a GitHub Actions job's identity to the Claude API. She wants a short command-line step and no pasted credentials.

Workload Identity Federation (WIF) fits: the job fetches a GitHub OIDC token at run time and exchanges it for a short-lived Anthropic access token. With `id-token: write` granted, the inputs are already inside the job, where the runner exposes `ACTIONS_ID_TOKEN_REQUEST_URL` and `ACTIONS_ID_TOKEN_REQUEST_TOKEN`.

```yaml
- name: Fetch GitHub OIDC token
  run: |
    curl -sS -H "Authorization: Bearer $ACTIONS_ID_TOKEN_REQUEST_TOKEN" \
      "$ACTIONS_ID_TOKEN_REQUEST_URL&audience=https://api.anthropic.com" \
      | jq -r .value > /tmp/gha-jwt
```

The request token travels as the bearer credential, and the audience is appended to the URL as a query parameter. `jq -r .value` pulls the JSON Web Token (JWT) out of the response, and the redirect saves it to `/tmp/gha-jwt`.